**Questions to settle before adding browser use to a Claude API project**

*Who runs the browser?* Your application does. Browser use is a client-side tool: Claude asks for actions such as loading a page or clicking, your code carries them out in a browser it controls, and your code sends the results back.

*Where should a Python or TypeScript team begin?* Begin with the browser toolset class in the SDK, which is in beta. The tool runner can drive that class. Handling Claude's browser calls in your own code is the manual alternative.

*Which models can use it?* The tool runs on Claude Opus 4.8 and later, Sonnet 5 and later, Haiku 5.5, and the Fable and Mythos models.

*Can an agent built on Managed Agents use it?* No. The browser use tool isn't available in Managed Agents.

*What goes in the request?* A single entry in `tools` declares the whole toolset:

```json
{
  "tools": [
    {"type": "browser_toolset_20260801"}
  ]
}
```

*Should the entry be named "browser"?* Leave `name` out. The entry has no `name` field, and its `type` identifies it.

*Is a beta header needed?* The tool itself needs none. The beta label applies to the SDK's toolset class in Python and TypeScript, and the `browser_toolset_20260801` entry is sent without a beta header.